An insurance-quote startup calls `/v1/agents` and `/v1/sessions` through a thin HTTP helper that one engineer wrote in an afternoon. The helper keeps growing, and a colleague asks whether an official library already wraps these endpoints.

The Anthropic SDKs do. They include support for Claude Managed Agents, covering `/v1/agents`, `/v1/sessions`, `/v1/environments` and related resources. That support is in beta, and the names reflect it, so a search for a top-level agents namespace can miss it.

To locate the bindings, the engineer opens the SDK repository for the team's language and searches for three strings:

```
BetaManagedAgents
beta.agents
beta.sessions
```

Some languages spell the namespace their own way, so the search should also try that language's equivalent. In Java, for example, agents are reached with `client.beta().agents()`. Once the matching classes and methods turn up, they can replace the home-made helper.